**Reading one domain of a Claude Tag bundle**

When you know a domain's ID and want that one record rather than every domain on the Claude Tag bundle, the request is a GET to /v1/organizations/claude_tag/bundles/{bundle_id}/domains/{domain_id}. It yields one `BetaClaudeTagBundleDomain`. The Anthropic TypeScript SDK wraps this lookup in a beta method named `retrieve`, which takes the domain ID as its leading argument:

```ts
client.beta.organization.claudeTag.bundles.domains.retrieve(domainID, { ...params })
```